**Troubleshooting: a learner or course is missing from Claude Academy Org reports**

Org reports in Claude Academy lists current members of your organization, for the courses that count toward it. A course counts toward whichever organization the learner was signed in with when the course first entered their Academy history. That entry happens by enrolling on Academy or by importing history from Skilljar, Anthropic's old course site, whichever came first, and it holds unless the learner later moves the course.

*The report itself isn't visible, and you are an admin.* Academy may be connected to a personal account or to another organization. Switch accounts by signing out of claude.ai, signing back in with the Claude account you use at work, and authorizing Academy again. Then choose Org reports from your avatar in the top right and approve access to reports if claude.ai asks.

*A new hire finished a course, but no row shows.* Ask where they first added it. A course first added in another organization stays out of your report, even when the learner finishes it after joining yours.

*A member took the course on a personal Claude account.* It appears only once the learner moves it to your organization. After the move it keeps its original dates.

*All of one person's rows vanished.* Leaving the organization removes a person's rows, past completions and badges included. The rows return if the person rejoins with the same Claude account.

*The rows vanished and the person never left.* The learner may have deleted their Academy data. That deletion, like deleting the Claude account, removes the rows permanently.